Forty minutes into a code migration, Olu's Python agent died on a message that was too long. He doesn't want to restart from a blank conversation and explain everything again.

The Python Agent SDK lets him resume the session after this error, `CLIJSONDecodeError`, which is raised when one message from Claude Code exceeds `max_buffer_size` (default 1,048,576 characters). If he holds a `ClaudeSDKClient` open, he first calls `disconnect()`, since Claude Code keeps running and can still make changes. Then he starts a new `query()` or `ClaudeSDKClient` with a larger limit and sets `resume` to the session's ID, which is `data["session_id"]` from the init `SystemMessage`.

```python
# session_id holds data["session_id"] from the init SystemMessage
options = ClaudeAgentOptions(
    max_buffer_size=64 * 1024 * 1024,
    resume=session_id,
)
```

Changes that tools made before the error remain in place.